Priya maintains a skill that formats quarterly reports, and three teammates have updated it over the past months. She has been keeping a spreadsheet of who uploaded what, and it no longer matches reality. She wants the actual history of that one skill from Anthropic itself.

The Claude API has an endpoint for this in its beta reference, called List Skill Versions. It is a GET request to `/v1/skills/{skill_id}/versions`, where Priya substitutes her skill's ID into the path:

```bash
curl https://api.anthropic.com/v1/skills/$SKILL_ID/versions \
    -H 'anthropic-version: 2026-10-21' \
    -H "Authorization: Bearer $ANTHROPIC_API_KEY"
```

The call covers a single skill, and it returns that skill's versions as a paginated list, meaning results arrive in pages that may need several requests. For her other skills, Priya sends the same request once per skill ID.